**Q: The folder names for new Cowork sessions look different on our Windows machines, and my script that looks for `local_` misses them. Was this deliberate?**

Yes. Two Claude Desktop releases for third-party (3P) deployments shortened paths so that they are less likely to exceed Windows path-length limits.

- v1.32352.0 (2026-08-17) gave new Cowork sessions much shorter folder names on disk. Tooling that matches the `local_` prefix should also match the new names.
- v1.32885.1 (2026-08-18) stored new Cowork sessions' Claude Code transcripts under a short fixed folder name, which the bundled Claude Code 2.1.234 supported.

Existing sessions were left unchanged both times and kept their folders, so have your script handle the old names as well as the new ones.